An unmarried personal trainer wants to see which federal income tax rates cover which income ranges in 2025. The tax-season-organizer skill in Anthropic's Small Business plugin lists these ranges, called brackets, for a single filer in the 2025 tax year:

| Taxable income | Rate |
|---|---|
| USD 0 – USD 11,925 | 10% |
| USD 11,926 – USD 48,475 | 12% |
| USD 48,476 – USD 103,350 | 22% |
| USD 103,351 – USD 197,300 | 24% |
| USD 197,301 – USD 250,525 | 32% |
| USD 250,526 – USD 626,350 | 35% |
| Over USD 626,350 | 37% |

Taxable income of USD 60,000, for instance, reaches the 22% bracket. The table holds for a single filer and for 2025 only. If the trainer asks about another year, the skill tells Claude not to reuse these brackets quietly or invent new ones.